**From ngrok tunnel to published app: stages of a Zoom Team Chat integration**

The partner-built Zoom plugin in the GitHub repository anthropics/knowledge-work-plugins includes a troubleshooting guide for Zoom Team Chat development. Several of its problems belong to particular stages in an app's life.

**First run.** During development, ngrok gives the local server a URL, and that URL is entered as the Bot Endpoint URL in Zoom Marketplace.

**Two hours in.** The guide traces the "ngrok session expired" error to free ngrok URLs expiring after 2 hours. The short-term fix is to restart ngrok and update the Bot Endpoint URL. For the long term, it suggests a paid ngrok plan or deploying to production.

**Each restart.** On the free plan, ngrok hands out a different URL every time it restarts. One remedy is an ngrok auth token for persistent URLs, which is a paid option. The other is to read the webhook address from an environment variable:

```javascript
const WEBHOOK_URL = process.env.WEBHOOK_URL || 'https://YOUR_PUBLIC_WEBHOOK_URL/webhook';
```

**Sharing with teammates.** Users can't install an app that is neither in Local Test nor published. For testing, the developer goes to Local Test → Generate Authorization URL and shares the result with the team.

**Going to production.** Two conditions apply at this stage, according to the guide. The app has to be submitted for Zoom review and published before users can install it in production. Its endpoints also must use HTTPS, because Zoom rejects HTTP endpoints.